# Troubleshooting briefing: a Zapier action comes back empty

**Applies to:** Zapier connections built with the build-connector skill in Anthropic's Small Business plugin, as described in its reference file `use-zapier.md`.

**Symptom.** Nothing errors, and the action simply produces nothing. The reference says this signature is shared by all three of the failures it names.

**Possible causes.**

- The owner disconnected the app account inside Zapier. Every call using that connection breaks at once.
- Zapier deprecated a trigger or action version. Notice usually appears in Zapier's changelog and nowhere the owner looks.
- The task limit was reached. Depending on the owner's plan settings, this can block calls silently.

**Rule.** The reference puts it in one sentence: "Empty output from a Zapier action is broken until proven empty." Claude is told to check before reporting "no records."

**What to check.** For actions that Claude calls on demand through the Zapier MCP server, the check is `inspect_zapier_actions`. That tool inspects the currently enabled apps and actions and resolves an action's exact schema. For a Zap, which is a standing automation that runs on Zapier's side without Claude, the check is the Zap's run history.

**Two cautions about names.** Zapier's own tool descriptions sometimes mention `list_enabled_zapier_actions`. That is an old name for a tool that no longer exists, and `inspect_zapier_actions` is the one to use. Action names carry their own risk: they aren't intuitive, and guessed names will fail. For that reason the reference has Claude call `inspect_zapier_actions` before every execute call, and not only when something looks wrong.